# House rules for an append-only transcript in a Claude API agent harness

These rules govern code that touches `messages` in a cached Claude API conversation. The prompt cache matches an exact prefix, so content that has been sent is treated as permanent.

**Rule 1: injected reminders are never removed.** Taking one out makes the cache miss from that position. On Claude Opus 5.5 and 5.6, Claude Sonnet 5.5 and 5.6, Claude Haiku 5.5, Claude Fable 5.1 and 5.2, and Claude Mythos 5.1 and 5.2, the edit also invalidates all later thinking blocks.

**Rule 2: effort changes travel as messages.** A new top-level `effort` value invalidates the messages cache. With beta `mid-conversation-output-config-2026-07-01`, a Python harness sends an empty-content system message instead:

```python
messages.append({"role": "system", "content": [],
                 "output_config": {"effort": level}})
```

Where the platform offers it, this works on Claude Fable 5.1 and 5.2, Claude Mythos 5.1 and 5.2, Claude Opus 5, 5.5 and 5.6, Claude Sonnet 5.5 and 5.6, and Claude Haiku 5.5 with thinking on.

**Rule 3: the effort message is appended and stays put.** By itself it is exempt from system-message placement rules, and the API accepts it at any position. It should still go after everything already sent and remain there. When it sits next to a system message that has content, both must satisfy the usual rules: follow a `user` message (or an `assistant` message ending in server-tool use), come last or precede an `assistant` turn, and never be `messages[0]`.

**Rule 4: tests allow for delayed effect.** The new effort applies to later turns. If the preceding turn holds only `tool_result` blocks, the change waits for a user turn containing new input.